Fitting an MCP tool's response under a size cap can be done by halving: keep the first half of the items, rounded up, rebuild the output, and check its length again. The loop stops once the text fits within `CHARACTER_LIMIT` or a single item is left. Anthropic's mcp-builder skill shows this in its SDK v2 guide for Node/TypeScript servers. Each rebuild of the page and its text, in whichever format the caller requested, is done by `render(users)`.

```typescript
while (users.length > 1 && result.text.length > CHARACTER_LIMIT) {
  users = users.slice(0, Math.ceil(users.length / 2));
  result = render(users);
}
```